Claude Mythos 5.2 is absent from Amazon Bedrock's `bedrock-mantle` endpoint, and so is Claude Fable 5.2. Amazon Bedrock serves both on `bedrock-runtime` only, the endpoint of the `InvokeModel` and `Converse` APIs. The two models illustrate a general rule: when a Claude model isn't among those supported on `bedrock-mantle`, the next place to look is the list of models on `bedrock-runtime`. AWS also documents which endpoint serves each model on its page "Endpoint availability by models".